The Claude Opus 5 line consists of three model IDs on the Claude API, one per version. Opus 5 is `claude-opus-5`, Opus 5.5 is `claude-opus-5-5`, and Opus 5.6 is `claude-opus-5-6`. The shortest of these IDs answers a request for "opus 5" specifically. A request for "opus" with no number at all resolves to `claude-opus-5-6`.